# Pairing session: "Do I have to write this to disk first?"

Two developers are adding a Claude API file upload to a Java program that uses the Anthropic Java SDK.

**Mira:** The summary exists only as a string. I was going to create a temporary file and upload that.

**Tomas:** You can skip the file. SDK methods that accept files take a `MultipartField`, from `com.anthropic.core`, and the builder's `value(...)` method takes an `InputStream`. Bytes in memory qualify once you wrap them in a `ByteArrayInputStream`.

**Mira:** Then how do I say what the upload is called and what type it is?

**Tomas:** Set both on the same builder, and hand the result to `FileUploadParams`:

```java
FileUploadParams params = FileUploadParams.builder()
    .file(
        MultipartField.<InputStream>builder()
            .value(new ByteArrayInputStream("content".getBytes()))
            .filename("document.txt")
            .contentType("text/plain")
            .build()
    )
    .build();
```

**Mira:** Two `build()` calls?

**Tomas:** The inner one finishes the `MultipartField`. The outer one finishes the `FileUploadParams`, whose `file(...)` method received the field.

**Mira:** Next month we also need PDFs, some local and some on a web server.

**Tomas:** The structure stays the same, and the stream changes. For a local path, pass `Files.newInputStream(Paths.get("/path/to/file.pdf"))`. For a URL, pass `URI.create("https://example.com/path/to/file").toURL().openStream()`. Use `application/pdf` as the content type, and a name such as `document.pdf` for the URL case.

**Mira:** So one helper method could accept an `InputStream`, a file name and a content type.

**Tomas:** Yes, and it would cover the path, the URL and the in-memory bytes.